Searching the change log for the word "block" returns zero rows, yet the developer at a furniture-rental company watched a colleague block a competitor's site for Claude in Slack an hour earlier.

The search term is the likely culprit. Claude Tag calls this kind of domain entry a block entry, but its rule events in the Activity Feed carry `action` with the value `deny`. The filter should select `ccr_agent_proxy_rule_created` and `ccr_agent_proxy_rule_updated` events whose `action` equals `deny`. The other two values are `allow` and `require_approval`, and neither marks a block entry.

If the corrected filter still finds nothing, the developer should confirm that the Compliance API was on when the colleague made the change, because the feed records nothing while it is off. The Claude Tag API is a beta for Claude Enterprise organizations only.